The `RUN test` line in a sandbox image Dockerfile for a self-hosted Claude Managed Agents server stops the build if `d/dumb`, the terminal description that the worker's `bash` reads, is missing. On Alpine with `bash` installed, it reads `RUN test -r /etc/terminfo/d/dumb`. On a base such as Debian or Ubuntu, use `/lib/terminfo` or `/usr/share/terminfo`, whichever holds `d/dumb`, both here and in `TERMINFO`. For a base that keeps the file in `/lib/terminfo`:

```dockerfile
ENV INPUTRC=/etc/inputrc TERMINFO=/lib/terminfo HISTFILE=/dev/null
RUN test -r /lib/terminfo/d/dumb
```